With a Client ID Metadata Document, Claude's registration details live at the HTTPS URL it sends as `client_id`, so the authorization server validates them at request time. The fetched document's own `client_id` has to equal the URL it came from. The requested `redirect_uri` has to be an exact match for an entry in `redirect_uris`, apart from loopback URIs, whose port is ignored because a native client like Claude Code binds an ephemeral port at runtime. Requiring non-loopback redirect URIs to have the `client_id` URL's origin is an optional extra. These checks belong in the `/authorize` endpoint.